**Q: Since the Code Modernization plugin reports failures, its failure rate should capture every machine where it broke. Is that a safe reading?**

No. The README of the Code Modernization plugin for Claude Code says the failure rates in its telemetry are "a floor, not a total." Two kinds of machine send nothing at all. One is a machine where the shell cannot start the plugin's telemetry hooks, for example Windows without Git Bash. The other is a machine that never starts a session with the plugin enabled. Problems on those machines are invisible in the counts, so the README advises reading the failure rates next to install counts and Claude Code's own hook-failure events.